# Skill Creator: An Overview of the Plugin

Skill Creator is a plugin in the Claude marketplace, listed at claude.com/marketplace/plugins/skill-creator. Its subject is skills themselves. The marketplace listing describes three jobs for the plugin: creating new skills, improving skills that already exist, and measuring skill performance.

## What the plugin contains

Under the heading "What's included," the Skill Creator listing shows a single item. That item is a skill named `skill-creator`. The plugin and the skill inside it therefore carry nearly the same name, with the plugin written as Skill Creator and the skill written in lowercase with a hyphen. The description of `skill-creator` closely follows that of the plugin: it creates new skills, modifies and improves existing skills, and measures how skills perform.

## When it is meant to be used

The listing names four situations for which Skill Creator is intended:

1. A user wants to create a skill from scratch.
2. A user wants to update or optimize an existing skill.
3. A user wants to run evals, meaning evaluations, to test a skill.
4. A user wants to benchmark skill performance with variance analysis, which looks at how much results vary.

These four situations line up with the plugin's three jobs. Building from scratch belongs to creation, and updating or optimizing belongs to improvement. Running evals and benchmarking both belong to measurement, so half of the listed uses concern testing a skill and not writing or editing one.